After a wholesale bakery moved its ordering assistant to Claude Sonnet 5.6, requests began to come back with a 400. The remote tool server was reachable, and its label in the request was the shop's display name, `Pâtisserie & Pains (Lyon)`.

The label is the likely cause. In the beta MCP connector, where the Claude Messages API connects to a remote MCP server under the flag `mcp-client-2025-11-20`, the server's name has to be simple. On Claude Opus 5.6 and Claude Sonnet 5.6, other names can return a 400. A safe name is short and uses only ASCII letters, digits, hyphens and underscores, like `example-mcp`. The accent, spaces, ampersand and parentheses all fall outside that set.

Rename the server in both places, since the two values must match:

```python
mcp_servers=[{"type": "url", "url": "https://example/sse", "name": "bakery-lyon"}],
tools=[{"type": "mcp_toolset", "mcp_server_name": "bakery-lyon"}],
```